# Admin Briefing: Availability and Controls for Claude Code Dynamic Workflows

**What launched.** On May 28, 2026, Anthropic introduced dynamic workflows in Claude Code, a feature meant to help Claude take on the most challenging tasks end-to-end by running many subagents in parallel. The announcement later carried an update: "Dynamic workflows are now generally available."

**Where they run.** General availability covers the Claude Code CLI, Desktop, and the VS Code extension for Pro, Max, Ultra, Team, and Enterprise plans. Dynamic workflows are also available on the Claude API, Amazon Bedrock, Vertex AI, and Microsoft Foundry.

**Default state.** The Pro plan differs from the others.

| Access route | Default state |
|---|---|
| Max, Ultra, Team, Enterprise plans | On by default |
| Claude Code via the API | On by default |
| Pro plan | Users can enable workflows in `/config` |

**Admin controls.** Admins can manage availability in settings. Organization admins also have the option of disabling workflows through managed settings.

**A user setting to know about.** Workflows do not start only from an explicit request. Claude Code has its own setting called `ultracode`, found in the effort menu. When a user switches it on, the effort level is set to `xhigh`, and Claude decides automatically when a task should be handled with a dynamic workflow.